The Task 4 reference of the initiating-coverage skill (equity-research plugin, anthropics/financial-services) carries a critical warning: "DO NOT START THIS TASK UNLESS TASKS 1, 2, AND 3 ARE COMPLETE". Those tasks are company research, financial modeling and valuation analysis, and starting chart generation without their outputs results in incomplete charts. When any of the three is unfinished, Claude is told to stop immediately and inform the user which tasks need to be completed first. It is also told not to create placeholder charts or skip charts due to missing data.